Before it can plan anything, a security-patch agent has to open several dependency files. Its logs show that the Sonnet model doing the work dependably asks the stronger model for a plan around turn 5. The team is considering a reminder at turn 2 anyway.

They use the beta advisor tool (`advisor-tool-2026-03-01`), where an executor model consults an advisor model that reads the conversation so far. A nudge, the user message reminding the executor to call, can set off that call before the executor has read the problem or gathered context, and the early call can displace a better-timed one.

Measurement comes first: record the turn at which the executor first calls the advisor. If it already calls reliably, typically starting at turn N, the nudge goes later than N. With N at 5, the Python loop constant becomes:

```python
NUDGE_TURN = 6  # greater than the usual first-call turn
```